An error, with no fallback to the standard model, is what Anthropic announced for fast requests to Claude Opus 4.8 once November 30, 2026 had passed. Two dates were given in the Claude Desktop v4.16336.0 release notes of 2026-11-03: deprecation took effect on October 30, 2026, and removal was scheduled a month later, on November 30. The feature being retired was fast mode on Opus 4.8, and standard Opus 4.8 does not answer such requests in its place.